Priya runs platform operations at a logistics company. A colleague has sent her an identifier for a message that Anthropic addressed to their organization, and she wants to pull up that one message from a script instead of asking someone to paste its text into chat.

The Claude API has an endpoint for this: Get Review Notice, part of the beta Compliance review notices API. A review notice is a message from Anthropic to an organization about its review cases or about the organization as a whole. The endpoint reads exactly one notice:

```
GET /v1/compliance/review/notices/{notice_id}
```

Priya puts the notice's ID, which has the form `rvn_...`, in place of `{notice_id}`. An Admin API key with the `read:compliance_review_cases` scope can make the call. A successful request returns a `BetaComplianceReviewNotice` object holding the notice.